A data analyst named Tomás charts how many conversations touched the Atlassian connector. His Claude Enterprise organization has members using Chat and Cowork unified, which puts Cowork's features inside claude.ai chat, and he wonders whether conversations in that mode are counted on a comparable basis.

They are. In results from Get Connector Usage (`GET /v1/organizations/analytics/connectors`, `read:analytics` scope), `chat_cowork_unified_metrics.chat.distinct_conversation_connector_used_count` is the same measure as `chat_metrics.distinct_conversation_connector_used_count`: distinct conversations in which the connector was used. The difference is that it covers activity recorded while members had Chat and Cowork unified turned on.

Tomás should label the number as approximate when he queries a date range with `starting_date` and `ending_date`, where the typical error is under 2%. It can also be null on aggregated rows where a distinct count cannot be computed, so his chart should show a gap there. The parent object is omitted where Chat and Cowork unified is not available.